A reviewer leaves one question on a parcel-tracking tool's Python script: why these numbers? The author picked a waiting time and a retry count late one evening and figured that Claude could adjust them if they proved wrong.

The script ships inside an Agent Skill, which on Claude Platform is a `SKILL.md` instruction file that can be accompanied by executable code. Configuration parameters in these scripts should be justified and documented to avoid "voodoo constants" (Ousterhout's law). If the author doesn't know the right value, Claude can't be expected to determine it. Unexplained magic numbers such as `TIMEOUT = 47` or `RETRIES = 5` are the pattern to avoid. Self-documenting constants carry their reasons with them:

```python
# HTTP requests typically complete within 30 seconds
# Longer timeout accounts for slow connections
REQUEST_TIMEOUT = 30

# Three retries balances reliability versus speed
# Most intermittent failures resolve by the second retry
MAX_RETRIES = 3
```